**For our domain change I made a custom attribute in Google Workspace to hold people's Claude addresses. Can I fill it in only for staff who already have Claude accounts?**

No, fill it in for everyone assigned to the Claude app. People with an existing Claude account get the email address on that account. People without an account yet get their own address. Anyone left blank may not be able to sign in.

This is an ongoing job: each new user you assign to the Claude SAML app later needs the attribute filled in too. The custom attribute method is for Google Workspace SSO without directory sync (SCIM), since SCIM always sends the primary email. Google Workspace support can help with custom attributes.